A deputy general counsel already has a written reserve policy and no patience for retyping its contents as interview answers. The litigation-legal plugin in the GitHub repository anthropics/claude-for-legal anticipates this. The In-house path of its `/cold-start-interview` setup skill works "templates-first": when a user uploads an exemplar, Claude is told to read it and ask only about gaps instead of walking the full structure from scratch.

Pillar 1 (Risk calibration) opens this way. Before any structured questions, Claude asks whether she has an existing risk-calibration memo, a reserve-policy document or an outside-counsel billing-guidelines doc. She can paste the contents, share file paths or say 'no'. If she shares one, Claude extracts the severity bands, materiality thresholds and authority ladder from it and asks about whatever is missing. If she says no, Claude walks the pillar question by question.